The text editor tool of the Claude API (`str_replace_based_edit_tool`) has example error texts for two file-access failures. "Error: File not found" fits the case where Claude tries to view or modify a file that doesn't exist. "Error: Permission denied. Cannot write to file." fits permission problems with creating, reading or modifying files. The application puts either text in a `tool_result` block, its reply to the tool call, with `"is_error": true`.

```json
{
  "type": "tool_result",
  "tool_use_id": "toolu_01A09q90qw90lq917835lq9",
  "content": "Error: File not found",
  "is_error": true
}
```